# Decision Guide: Choosing a Tool Search Strategy for an MCP Host

A Model Context Protocol (MCP) host that uses progressive discovery keeps tool definitions out of the model's context and offers a `search_tools` meta-tool for finding them. Something has to decide which tools that search returns. Work through the questions below.

**Does your model provider already offer tool search?** Some do. OpenAI and Anthropic both support it natively, and it is worth checking any other provider's documentation for an equivalent. Where it exists, you may prefer the platform's version to a custom one. Write your own if the provider has none, or if you need specialized retrieval logic such as domain-specific ranking or access-control filtering.

**If you are building it, which retrieval method fits?**

| Strategy | How it works | Strength | Note |
| - | - | - | - |
| Keyword-based | Keyword matching with BM25 or regex | Simple and effective | Particularly good when tool names and descriptions are descriptive |
| Embedding-based | Vector-similarity retrieval over tool descriptions | Better with synonyms and semantic matching | |
| Subagent-based | A secondary model picks the tools for the task | Usually works very well | Can cost more than keyword or embedding search |
| Hybrid | Several approaches combined | Draws on more than one method | |

For the subagent option, the secondary model is often a small, fast one such as Claude Haiku or Gemini Flash.

**Does no single method cover your queries?** Go hybrid. One form scores tools across both a keyword ranking and an embedding ranking. Another picks a different strategy depending on the use case or on the query itself.